What happens when a reviewer and an author keep disagreeing? A staff engineer migrating a game server wants neither an endless argument between agents nor a coin toss hidden in the results. The gap inventory prompt in Anthropic's Claude Code Migration Kit limits the dispute. The gap inventory is a table of proposed translations, and skeptic reviewers are agents that attack its entries with cited lines. If a reviewer refutes an entry with evidence, Claude revises it once and resubmits it. If it is still contested, the row is marked UNKNOWN. The prompt's instruction is "No guessing": the UNKNOWN row goes into the table together with the question the human needs to answer. The engineer sees these rows in the report at the end of the step.